Claude Fable 5 got stuck while changing the harness behind Base44's in-app agent, according to Anthropic's July 2026 customer story. It reasoned that the same problem had probably been solved elsewhere in the codebase, investigated that part, and came back with the fix. Yoav Orlev, Base44's Head of Product, said this kind of reasoning was "something we haven't seen so often in other models."